RileyBot, the Claude-powered K-12 learning assistant, addresses the problem of students waiting for a teacher, according to its architect Adam Webster. In a normal classroom, he said, three students might be stuck while the teacher helps one. Now the teacher can tell those three to get started with RileyBot, and on returning hears "we're okay; we sorted it ourselves." Webster said the students feel amazing because they were in control of solving the problem, even though RileyBot helped.